**URL policy: optional polish, or needed on day one?**

That depends on the browser. For a throwaway browser you can start without one, but write it before a driver runs against anything else. A URL policy is a check that you configure for `navigate` calls in the browser toolset of Anthropic's Python and TypeScript SDKs (beta), and the SDK runs it before sending the call to your driver, the code that operates the browser. With no policy written, the SDK checks no URL at all. The second precaution belongs at the same stage: use a browser profile that isn't signed in to any account whose data or actions you wouldn't hand to Claude.